An apartment-rental platform needs a small cron job that forwards new security sign-offs from its Claude organization to the alerting system a few minutes after they appear, without gaps or repeats.

The pattern for Security posture activities is a loop over the Compliance API Activity Feed with a 4-hour look-back window:

```text
query = activity_types[]=org_security_control_attestation_updated
      & created_at.gte={now - 4 hours}
      & order=asc
      & limit=5000
cursor = null
loop:
  if cursor is null:
    page = GET /v1/compliance/activities?{query}
  else:
    page = GET /v1/compliance/activities?{query}&after_id={cursor}
  for activity in page.data:
    if activity.id is not in stored_ids:
      store(activity)
      add activity.id to stored_ids
  if not page.has_more: break
  cursor = page.last_id
```

Only activities with an unseen `id` are stored. The run ends when `has_more` is false; otherwise the page's `last_id` becomes `after_id` for the next request. The window exists because these activities can become queryable late. Schedule the loop as often as the alerts need, for example every 5 minutes.